An observability engineer at an education company traces a Go tutoring service with OpenTelemetry, the open standard for traces, in which each operation is recorded as a span. When Claude declines a request, she wants to see what kind of refusal it was, so she wrote extra code that copies that detail into her traces.

The Anthropic Go SDK's client now records it. Version 2.22.0, released on 2026-12-14, added the refusal category to the client's OpenTelemetry spans. After moving the service to 2.22.0 or a later version, she can look for the refusal category on the spans that the client produces, check that her tracing tool shows it, and then retire the code that copied it by hand.